**Q: I've used a few Claude plugins, and I like to check the tool list first. I remember the Digits one exposing four tools, one of them for querying transactions. Correct?**

Yes. The Digits plugin's page in the Claude plugin marketplace lists four tools:

- `list_businesses`
- `select_business`
- `list_business_users`
- `query_transactions`

Three of the four names refer to businesses (listing them, selecting one, and listing a business's users), and the fourth, `query_transactions`, is the one you remembered. The listing gives these tool names alongside its description of the plugin as a live data feed of your Digits financials for Claude.